**Q: I read that the Taskaid connector can't delete anything, so Claude can't overwrite what I've already written there either, correct?**

Only the first half holds. No tool in the Taskaid connector for Claude deletes anything. However, a save can replace a note or a day's plan, so text that you wrote earlier can be overwritten. If you have already written a plan for Monday in Taskaid, the personal workspace for tasks and day planning, and Claude saves a new plan for that day, the save can take the place of your version. The same applies to a note: the absence of a delete tool does not prevent a save from replacing it.